A developer asking which HTTP library carries Claude API requests in the Anthropic Python SDK should check the installed version. For `anthropic` 1.0 and later, the answer is not `httpx` but `httpx2`. The timeout class exposed by the SDK as `anthropic.Timeout` comes from that library and is the same thing as `httpx2.Timeout`.

```python
import anthropic

# anthropic.Timeout is httpx2.Timeout since 1.0
client = anthropic.Anthropic(
    timeout=anthropic.Timeout(60.0, read=5.0, write=10.0, connect=2.0),
)
```